**Q: Writing error handling for skill deletion on the Claude API. What failures should I expect?**

Plan for two endpoint-specific error codes plus the general ones. The beta Delete Skill endpoint, `DELETE /v1/skills/{skill_id}`, lists these codes:

- `claude_code_key_creator_not_member`, returned with HTTP status 400
- `organization_on_hold`, also returned with HTTP status 400

Since the two share status 400, the status line alone won't tell you which one occurred, so read `error.details.error_code` in the response body. Your handler also needs a fallback branch, because any Claude API method, Delete Skill included, can return the general HTTP errors as well.